**Server count dipped to one after I removed the Helm overrides. Did I break something?**

*We had stopped our autoscaled self-hosted Claude Managed Agents servers on Kubernetes for an upgrade. I got two running with the override flags, reran without them, and watched one disappear.*

That dip is expected. Starting stopped autoscaled servers takes two consecutive `helm upgrade` runs. The first adds these options:

```bash
--set server.autoscaling.enabled=false --set server.replicas=2
```

The second omits them, which turns autoscaling back on, and the number of servers briefly drops to one as it does. Start that second run only when the servers from the first are ready.

A conflict reported by Helm is a different matter. If you see one during this process, follow the documented fix for `.spec.replicas` conflicts.